**The `/<plugin-name>:<skill-name>` form in Claude Code**

`/<plugin-name>:<skill-name>` is how a plugin's skill appears in a Claude Code session that has the plugin loaded. The plugin's name comes first, then a colon, then the skill's name. A skill tells Claude when and how to do a task. As an example, a plugin named `expense-reports` with a skill named `file-expense` produces this entry:

```text
/expense-reports:file-expense
```